**Review comment: "the `Model` alias forgot `.Beta`"**

*A teammate flagged my C# file for Claude's tool runner because two aliases contain `Beta` and the third doesn't. Is he right that it's a slip?*

No, the mix is the established pattern for the C# SDK's tool runner, which is a beta feature. `MessageCreateParams` and `InputSchema` are aliased to their versions in `Anthropic.Models.Beta.Messages`. `Model` is aliased to the non-beta `Anthropic.Models.Messages.Model`, and you use it to select a model, as in `Model.ClaudeOpus5_6`. The same header also imports `Anthropic.Helpers.Beta` and `System.Text.Json`. Compare your file with the complete set of directives:

```csharp
using System.Text.Json;
using Anthropic;
using Anthropic.Helpers.Beta;
using Anthropic.Models.Beta.Messages;
using MessageCreateParams = Anthropic.Models.Beta.Messages.MessageCreateParams;
using InputSchema = Anthropic.Models.Beta.Messages.InputSchema;
using Model = Anthropic.Models.Messages.Model;
```